**Get Google-Managed Data Controls** is an endpoint in the Providers group of the Claude API's beta User Profiles API. It is a read operation that returns a user profile's encryption keys and storage buckets for Claude on Google Cloud's Agent Platform, and it reports the status of each region along with them. The request uses the GET method, with the profile's identifier placed in the `{user_profile_id}` segment of the path:

```
GET /v1/user_profiles/{user_profile_id}/providers/google/data_controls
```